From 0.64 to 0.98 is a large enough jump that a developer might hope any prompt fix would produce it. The numbers come from one measured migration of a Claude app, where the mid-tier model at low effort was scored under a dated prompt and again after cleanup on the frozen model. Nobody has tested whether the lighter, mechanical Step 1 audit could do the same by itself. The edits responsible were of the heavier kind: the round-3 transcript-driven cleanup.